A developer who already works with the GitHub CLI (`gh`) doesn't need the browser flow to link GitHub to Claude Code cloud sessions. The terminal route needs the Claude Code CLI, and members of a Team or Enterprise plan can use it only once an Owner has turned on Quick setup for their organization. With those conditions met, the command to run inside the Claude Code CLI is `/web-setup`.